**The six-part latency report skeleton**

The report skeleton for Claude API latency optimization fixes section order and leaves the rest flexible:

1. Today's speed, from logs or "not measured yet"
2. Results
3. What was assumed: scope, the wait and percentile, quality bar, cost limit, platform, where and when the baseline was measured
4. Where the time goes
5. What was tried
6. What's left, and the next step

A report file in this form suits anything with tables; a single change needs only a short before-and-after.